# Recipe: sorting failed deployment runs by urgency

Failed runs of a Claude Managed Agents scheduled deployment (beta) do not all need the same response. A deployment run is the record of one attempt to start a session, and a failed one carries `error.type`. This Python SDK loop sorts them:

```python
for run in client.beta.deployment_runs.list(
    deployment_id=deployment.id,
    has_error=True,
):
    kind = run.error.type
    if kind == "session_rate_limited_error":
        print("wait for the next occurrence", run.created_at)
    elif kind == "session_creation_rejected_error":
        print("still active, investigate", run.error.message)
    else:
        print("check whether the deployment paused", kind)
```

**First branch.** Session creation hit a rate limit. The run is logged right away, nothing retries it, and the schedule tries again at its next occurrence. Rate limits on API calls made inside a session are a separate matter, which the session handles itself.

**Second branch.** The deployment does not pause when a run's session can't use the async tools that the deployment turns on, or when its model is retired on Claude Platform on AWS. If async tools keep causing failures, switch them off:

```python
client.beta.deployments.update(deployment.id, async_tools={"type": "disabled"})
```

**Third branch.** Unrecoverable errors pause the deployment after the failed run is recorded. Examples are an archived subagent that the agent references (`agent_archived_error`), an archived environment, and an archived vault. The deployment's `paused_reason.error.type` repeats the run's error type.

To learn of state changes without polling, use webhooks. The three lifecycle operations, `client.beta.deployments.pause`, `unpause` and `archive`, each take the deployment ID, and every lifecycle change emits an event listed under Deployment events.